`TryPick*` is the Anthropic C# SDK idiom for narrowing a response block to a concrete type inside a condition. Each method, such as `TryPickThinking` or `TryPickText`, is called on an item of `response.Content` and delivers the typed block through an `out` variable. Chaining the calls with `else if` covers several block types in a single loop over a Claude response.

```csharp
foreach (var block in response.Content)
{
    if (block.TryPickThinking(out ThinkingBlock? t))
        Console.WriteLine($"[thinking] {t.Thinking}");
    else if (block.TryPickText(out TextBlock? text))
        Console.WriteLine(text.Text);
}
```